**Building a lookup from flagged message to agent session ID. Is the message read the only place I need to check?** Our sessions run on Anthropic's Claude Managed Agents service.

Build two paths. On Claude Platform, when the Safety Cases API (beta) read of such a message succeeds, the session's ID is in `details.content`, and you extract it the same way you would from a Transcript file.

Some flagged messages from those sessions can't be read this way and return a 404 error. Your fallback for them is the Transcript file itself, which Anthropic writes to the workspace's Case bucket in your own cloud account. Get the session's ID from that file. Have the lookup try the read first, then turn to the bucket on a 404.